A graduate student, Chidi, asks Claude Code to search the web for recent coverage of battery recycling and names five publications he wants included. The search fails with `The following domains are not accessible to our user agent`, followed by two of the sites he named. He assumes his campus connection is to blame and thinks about switching networks.

This message comes from the API during a web search in Claude Code, and it lists the sites involved. The fix is to ask Claude to search again without the sites that appear in that list.

Chidi reads the two domains from the message and writes, "Run the search again, leaving out those two sites." His other three publications were not listed, so they stay in the request.